**Is there a way to work with GoDaddy from inside a Claude chat?**

Yes. The Claude marketplace on claude.com lists a GoDaddy plugin, and its listing describes it this way: "Find domains, explore products, set up email, and manage your GoDaddy store — all from chat." Those four jobs map onto the tools that the plugin exposes. For example, `suggest_domains` deals with domains, `create_cart` with putting products in a cart, `create_mailbox` with email, and `create_store_product` with the store. The listing page has an "Add to Claude" link for the plugin.